# Roadmap memo: the dates that matter for a service built on Claude Opus 5.5

**To:** the platform team. **Subject:** calendar entries for our dependency on `claude-opus-5-5`.

Three dates describe Claude Opus 5.5, and each means something different.

1. **September 22, 2026** is the day the model was released.
2. **September 22, 2027** is the earliest possible retirement date. The commitment is "not sooner than" that day, so it is a lower bound and should not be entered as a scheduled shutdown.
3. **June 2026** is the knowledge cutoff. It applies twice: the training data cutoff and the reliable knowledge cutoff both fall in that month. The reliable knowledge cutoff marks the date through which the model's knowledge is most extensive and reliable.

**Current standing.** The lifecycle status of Claude Opus 5.5 is "Active (legacy)". The model remains available, but it is no longer the current Opus model. Claude Opus 5.6 holds that position, and Anthropic suggests considering a move to it.

**What a move would touch.** The two versions share a 1M-token context window, a 128K maximum output on the synchronous Messages API, and base prices of $4 per million input tokens and $20 per million output tokens. Both keep adaptive thinking (the model decides how much to think) always on, and both default the effort parameter to `medium` on the Claude API. Among these specifications, the knowledge cutoff is the one that differs: October 2026 for Claude Opus 5.6.

**Proposed actions.**

- Book a migration review ahead of September 22, 2027.
- Read the guide on migrating from Claude Opus 5.5 to Claude Opus 5.6 for the changes between them.
- Use the Models API, which lets code query a model's limits and capabilities, in place of figures copied by hand into our wiki.